Access Transparency does not extend to requests made to Claude Models on Google Cloud (Google managed). The exclusion is relevant to organizations that set up Enterprise Frontier Safeguards (EFS), a beta offering, on Google Cloud's Agent Platform. EFS there keeps encrypted copies of covered prompts and responses in Cloud Storage buckets in the customer's project, while Access Transparency leaves the customer's requests to the Google-managed Claude models uncovered.